"Can we bill customers by counting the reasoning text on screen?" asks the product lead of a code-review service built on the Claude API. The team shows Claude's reasoning live beside each pull request, following Anthropic's example "Streaming thinking summaries", and the lead assumes that text is everything Claude produced.

It isn't. Thinking is the work Claude does before answering, and what the example shows as it arrives is a summary of that work. A different model writes the summary from Claude's full thinking and keeps the key ideas. No value of the `display` setting returns the raw thinking.

The API charges for the full thinking with any `display` value, so the team should not treat the visible summary as what it pays for. For the rare case that requires raw thinking, the route is Anthropic sales at sales@anthropic.com.